Grace manages a startup's tooling costs and worries about unattended Claude Code jobs that run long overnight. Her current safeguard is a timer that kills the process, which says little about money.

The Claude Code CLI flag `--max-budget-usd` ends a run once estimated spending on API calls reaches the amount she sets. It is available in print mode (`-p`) only, and whatever subagents spend counts toward the total:

```bash
claude -p --max-budget-usd 5.00 "query"
```

She should not read the number as a guaranteed ceiling. Claude Code compares the cap with its own client-side cost estimate, and that estimate may not match the bill. Spend can also go past the cap. Grace therefore leaves headroom by setting the flag below the most she is willing to pay for a run.